**Q: How do I say which operating systems and app versions my bundled MCP server works with?**

A: Declare them in the `compatibility` block of `manifest.json`. In an MCPB, the format that packages a local MCP server with its runtime, this block gives a Claude Desktop version range and a list of supported platforms. The example in the build-mcpb skill, from Anthropic's mcp-server-dev plugin, reads:

```json
"compatibility": {
  "claude_desktop": ">=1.0.0",
  "platforms": ["darwin", "win32", "linux"]
}
```

Here `claude_desktop` holds the version range, `>=1.0.0` in this example, and `platforms` names three targets: `darwin`, `win32` and `linux`.